**Which limits can stop you on Pro, Max, or Ultra?**

Devon, a policy analyst, is comparing paid Claude plans with a colleague. He sometimes gets paused mid-afternoon and can work again a few hours later, while his colleague on Ultra says that never happens to her.

Their plans have different limits. Most paid Claude plans have a session limit that resets every five hours and also a weekly limit. The Ultra plan has a weekly limit, and verified Ultra accounts don't have a five-hour limit. Max and Ultra plans add a separate weekly limit for Fable.

If Devon wants to keep going when he reaches a limit, he can enable usage credits in **Settings > Usage** and buy some. Usage credits, available on Pro, Max, and Ultra, move his requests to pay-as-you-go pricing at standard API rates once a limit is fully used.